The "Who's affected" questions in the aia-generation skill (ai-governance-legal plugin, Anthropic's claude-for-legal repository) cover three points at intake. Claude asks whether the AI's output acts on employees, customers or third parties. It asks who bears the harm if the AI produces an error such as a false positive, false negative or hallucination, and what the worst realistic case is. It also asks whether vulnerable groups, including minors, job applicants, people in financial distress or patients, are disproportionately in scope.